In the skill-creator guide from Anthropic's plugin-dev plugin, a `big-query` skill demonstrates how to plan a reference, which is documentation that Claude loads into context as needed. The skill would answer queries like "How many users have logged in today?" The analysis finds that querying BigQuery requires re-discovering the table schemas and relationships each time. A `references/schema.md` file documenting the table schemas is therefore helpful to store in the skill.